Each user of Claude Desktop on third-party (3P) gets a 10 GB disk by default for the working files of tasks, and from version 19.9903.0 an administrator can raise it as far as 100 GB. Whatever is added must also be added to the recommended free disk space: a 30 GB disk on Windows means 20 GB more on top of the 20 GB recommendation. The key is `workspaceVmDiskSizeGB`. Versions earlier than 19.28495.0, and deployments on a Claude apps gateway, take the older name `coworkVmDiskSizeGB` instead.